**Asking Claude Tag to show its work**

Claude Tag, the Claude app mentioned as `@Claude` in Slack, can be asked to show its work, and doing so is a check to run before you share or act on a result. Open the source links it posted, then ask "which channels did you search?" or "show me the query you ran". For numbers and facts that matter, build the check into the request itself by adding "include the source for every figure" or "show me the query".